**Auto mode as Claude Code's built-in starting mode**

Auto mode, the permission mode in which a classifier model reviews actions instead of prompting you, is the built-in starting permission mode for interactive terminal and VS Code sessions in Claude Code v2.1.283 or later. From that version on, this holds on every plan and every provider. On earlier versions, auto mode is the built-in starting mode only on Pro, Max, Ultra, and Team plans.